The Anthropic SDK honors `x-should-retry: false` automatically when a Compliance API call returns 500. That header marks a deterministic failure, one that fails the same way on every attempt, and SDK users need no extra code to respect it. The situation differs for an integration built on a generic HTTP retry library that retries every 5xx. Such an integration must add its own check and suppress the retry whenever `x-should-retry` is `false`.